No API key has to be pasted: the user adds a server URL, and both client registration and sign-in take place in the browser. The condition is that the MCP client, the application connecting to the server, is OAuth-capable, and any such client will work. This is how the Claude marketplace listing for Vertiso Memory describes connecting to its memory layer for AI agents.